**Reporting what a drag or hover changed in the same reply**

After Claude drags a slider or hovers over a chart, it may want to see the page's new state. Your application can supply that view in the reply to the action itself: capture the viewport after acting and place the capture next to the text acknowledgment. Claude then has the outcome and needs no separate `screenshot` call. In the browser use tool (`browser_toolset_20260801`) this is an optional `image` block on the member's `tool_result`, permitted everywhere except on the tab-management results of `new_tab`, `list_tabs`, `switch_tab`, and `close_tab`.